**We're moving Claude Desktop on 3P from Amazon Bedrock to Claude Platform on AWS. The config still has keys like `inferenceBedrockProfile`. Are those leftovers, and can we keep our model IDs?**

Those keys belong there. Some configuration keys for Claude Platform on AWS, including `inferenceBedrockProfile` and `inferenceBedrockSsoStartUrl`, contain `Bedrock` because the Amazon Bedrock provider uses the same keys.

The model IDs do have to change. Replace each Bedrock model ID in your configuration with a Claude API model ID, such as `claude-sonnet-5-5`. If you reuse a role from the Bedrock setup, also give it the Claude Platform on AWS policy, which allows `aws-external-anthropic:CreateInference` and `aws-external-anthropic:CountTokens` on your workspace, along with `sts:TagGetWebIdentityToken` and a conditioned `sts:GetWebIdentityToken`.